**Missing `call_def456`: an invalid MCP sampling sequence**

`call_abc123` (Paris) and `call_def456` (London) are two `get_weather` tool uses in one assistant message of a Model Context Protocol (MCP) sampling conversation. If the next user message returns a result only for `call_abc123`, the assistant's text response that follows is invalid, because not all tool uses were resolved. The valid sequence puts both results in that single user message first. Sampling, the feature for requesting LLM completions via the client, is deprecated as of protocol version 2026-07-28: new implementations SHOULD NOT adopt it, and existing ones SHOULD migrate to LLM provider APIs.